"Why is it reviewing my downloads folder?" asked Lucía, who maintains a museum audio-guide app. She had launched a sample multiagent reviewer from the place where she saved it, and she could find no setting for the project path.

With Anthropic's orchestration mode example, a Python Claude API agent on `claude-opus-5-6` that hands subtasks to parallel subagents, the starting location is the choice that matters. Start it from the directory the agents should work in, for instance the root of the repository under review:

```bash
python orchestration_mode.py "Review this repository for flaky tests and propose fixes."
```

The quoted text becomes the task. Lucía should pick the location with care: the agents execute model-written bash commands directly on her machine with no sandbox. Both the directory and the surrounding environment have to be ones she is comfortable exposing.